During a live online art auction, bidders type questions such as "Is the frame original?" while the clock runs. Several close the chat panel before Claude's reply appears, even though the answers turn out to be accurate. The developer has been polishing answer quality and hasn't measured the silence at the start.

That silence is captured by time to first token (TTFT), the time between a model receiving a prompt and generating the first token, or smallest unit, of its output. TTFT is an important indicator of responsiveness, particularly for interactive applications, chatbots, and real-time systems where users expect quick initial feedback, and an auction chat is all three. When TTFT is lower, the model starts its response faster and the experience feels more seamless and engaging. To look for improvements, the developer can examine model size, hardware capabilities, network conditions, and prompt complexity, which can each influence it.